A scheduled job at a vineyard tour booking site ran twice by accident. The second attempt to tell Anthropic about the same Amazon S3 bucket was refused, and the output of the first run is gone.

Anthropic accepts a bucket's registration once for customer-owned storage under Enterprise Frontier Safeguards (EFS, in beta), and it turns down a repeat. The first run already created an External Storage, which is Anthropic's record of the bucket. To locate it, the developer lists the organization's records with the Admin API:

```http
GET /v1/organizations/external_storage
authorization: Bearer $ANTHROPIC_AUTH_TOKEN
anthropic-version: 2026-10-21
anthropic-beta: efs-2026-10-01
```

The token needs the `org:admin` scope and must belong to an account with the admin role. From the list, he finds the existing record for his bucket and keeps its `id`, which starts with `estrg_`, for the remaining steps.